**Will my Python request code survive a switch from the direct Claude API to Claude Platform on AWS, or is this a rewrite?**

It survives. Claude Platform on AWS is Anthropic-operated access to the Claude API through AWS infrastructure, and its client is used exactly like the first-party `Anthropic()` client. The constructor is the line that changes:

```python
from anthropic import AnthropicAWS

client = AnthropicAWS()  # previously Anthropic()
client.messages.create(
    model="claude-opus-5-6",
    max_tokens=1024,
    messages=[{"role": "user", "content": "Summarize this ticket."}],
)
```

`client.messages.create(...)`, `client.beta.sessions.*` and the other calls keep their names, and model IDs stay bare, as in `claude-opus-5-6`. The new client needs an AWS region and a workspace ID, from constructor arguments or from `AWS_REGION` and `ANTHROPIC_AWS_WORKSPACE_ID`. API parity has some per-feature exceptions, so check the features your code depends on.